# Exercise: match the MCP object to its Python helper

You run your own Model Context Protocol (MCP) client, an initialized `ClientSession` called `mcp_client`, next to `client = AsyncAnthropic()` from the Anthropic Python SDK. The module `anthropic.lib.tools.mcp` converts MCP types to Claude API types. Choose a helper for each task before reading the answers.

1. Send the server's prompt `my-prompt` to `claude-opus-5-6` as the conversation.
2. Ask `claude-opus-5-6` to summarize `file:///path/to/doc.txt` within a single user message.
3. Upload `file:///path/to/data.json` and print its file ID.
4. A conversion raises `UnsupportedMCPValueError`, and the value turns out to be a resource link. What do you change?

## Answers

**1. `mcp_message`**, applied to every message of the fetched prompt:

```python
from anthropic.lib.tools.mcp import (
    mcp_message,
    mcp_resource_to_content,
    mcp_resource_to_file,
)

prompt = await mcp_client.get_prompt(name="my-prompt")
response = await client.beta.messages.create(
    model="claude-opus-5-6",
    max_tokens=1024,
    messages=[mcp_message(message) for message in prompt.messages],
)
```

**2. `mcp_resource_to_content`**, because the resource must become a content block beside the instruction:

```python
resource = await mcp_client.read_resource(uri="file:///path/to/doc.txt")
response = await client.beta.messages.create(
    model="claude-opus-5-6",
    max_tokens=1024,
    messages=[
        {
            "role": "user",
            "content": [
                mcp_resource_to_content(resource),
                {"type": "text", "text": "Summarize this document"},
            ],
        }
    ],
)
```

**3. `mcp_resource_to_file`**, which prepares a file object for upload:

```python
file_resource = await mcp_client.read_resource(uri="file:///path/to/data.json")
uploaded = await client.files.upload(file=mcp_resource_to_file(file_resource))
print(uploaded.id)
```

Tasks 2 and 3 both begin with `read_resource`; the destination of the resource decides the helper.

**4. Resolve the link with your MCP client before calling the helper.** Resource links are among the values that can make conversion fail, along with unsupported content types and MIME types. SDKs in Go, Java, and C# report the failure under different error names.